# Questions from a team building an iOS and macOS assistant on Claude

**Our apps use App Attest. Which Claude models became available to them?**
As of January 5, 2027, iOS and macOS apps that use App Attest can call Claude Opus 5.6 and Claude Fable models. The model ID for Claude Opus 5.6 is `claude-opus-5-6`.

**We want Claude to look up orders using a function we wrote. Does Claude run that function?**
No. On Claude Platform this is a custom tool, and execution stays on your side. The sequence has three parts: Claude asks for the tool to be called, your code runs it, and your code sends the result back.

**A service we use offers its tools on a remote MCP server. Must we build an MCP client?**
The MCP connector exists to remove that step. It links Claude to remote MCP servers so that Claude can call the tools they offer, with no MCP client of your own to run.

**How do we choose between those two features?**
Ask where the tool lives. Logic that your own code executes fits custom tools. Tools already served by a remote MCP server fit the MCP connector. In the examples above, the order lookup is a custom tool and the outside service is a case for the connector.

**Can users ask about a photo?**
Vision is the relevant feature. Claude can read and analyze images that you send to it.